`tool_configs` is an option accepted by the constructor of the Anthropic Python SDK's computer toolset, `computer_toolset_20260801`. The toolset appears in a request as one `tools[]` entry covering a whole family of desktop tools, and `tool_configs={"cache_control": {"type": "ephemeral"}}` sets `cache_control` on that entry. You pass it when instantiating your subclass of the beta class `BetaAbstractComputerToolset20260801`:

```py
# MyDesktop subclasses BetaAbstractComputerToolset20260801 and passes **options to super().__init__
desktop = MyDesktop(
    backend,
    confirm=confirm,
    tool_configs={"cache_control": {"type": "ephemeral"}},
)
```